A developer who has run `ant auth login` has a profile that PHP code can authenticate with, and so does not need to pass a key in the script. The same holds for anyone who has set `ANTHROPIC_API_KEY` or `ANTHROPIC_AUTH_TOKEN` as an environment variable. What picks up these credentials for Claude Managed Agents work is the Anthropic PHP SDK's default constructor call, `new Client()`, on the class imported from `Anthropic\Client`.

```php
use Anthropic\Client;

$client = new Client(); // credentials resolved from the environment
```